**Organization, AWS account, or Google Cloud project**

"Account," in preserved thinking's rule that some models' thinking blocks work only in the producing account or a linked one, maps to a different unit per platform:

* **Organization:** Claude API, Claude Platform on AWS, Claude Models on Google Cloud (Anthropic managed), Microsoft Foundry
* **AWS account:** Amazon Bedrock
* **Google Cloud project:** Claude Models on Google Cloud (Google managed)

The rule covers blocks from Claude Fable 5.2, Mythos 5.2, Opus 5.6, Sonnet 5.6, Sonnet 5.5, and Haiku 5.5.